Did a usage limit halt a Claude Code background agent, did a message reach it too late to count in its result, or is it merely waiting for background work of its own? Since October 14, 2026, each of these states is spelled out in background agent notifications, which Claude Code 2.1.299 improved for that purpose.